Kwame is configuring a request template in his team's HTTP client so that colleagues can look up the organizations under their parent organization. The form has a headers table, and he wants to know which rows belong in it.

The Compliance API's `GET /v1/compliance/organizations` endpoint defines two headers, both strings. `anthropic-version` is not marked optional, so it goes in the template. `x-api-key` is optional. A request can go without `x-api-key`, as in this call, which sends the compliance API key as a bearer token in an `Authorization` header:

```bash
curl https://api.anthropic.com/v1/compliance/organizations \
    -H 'anthropic-version: 2026-10-21' \
    -H "Authorization: Bearer $ANTHROPIC_COMPLIANCE_API_KEY"
```

Following that example, Kwame's template needs one row for `anthropic-version` with the value `2026-10-21` and one row for `Authorization` that carries the key.